**My non-interactive Claude Code runs keep timing out because an MCP server asks a question mid-call and nothing answers it. How do I get those questions answered?**

Those questions are elicitation requests, which an MCP server sends when it wants input during a tool call. An answer has to arrive before the call's time limit, and you have three ways to supply one:

* Set up an `Elicitation` hook that answers the server's requests.
* In a TypeScript Agent SDK application, make your `onElicitation` callback return its answer before the limit runs out.
* Run the task in an interactive session instead and answer the server's dialog yourself.

If an answer just needs more time, you can also set a longer `timeout`, in milliseconds, in the server's configuration entry.